**Decision guide: which cancel request fits your platform?**

The beta Cancel a Message Batch call, which stops a group of requests submitted through the Message Batches API, ends in `/v1/messages/batches/$MESSAGE_BATCH_ID/cancel` on all three platforms below. The host and the authentication differ, so choose by where you reach Claude.

**If you call the Claude API directly**, use `api.anthropic.com`, pass your API key as a bearer token, and send an empty POST:

```bash
curl https://api.anthropic.com/v1/messages/batches/$MESSAGE_BATCH_ID/cancel \
    -X POST \
    -H 'Content-Length: 0' \
    -H 'anthropic-version: 2026-10-21' \
    -H "Authorization: Bearer $ANTHROPIC_API_KEY"
```

**If you use Claude Platform on AWS**, target the regional host and sign the request with AWS SigV4 (AWS request signing), using AWS credentials:

```bash
curl https://aws-external-anthropic.$AWS_REGION.api.aws/v1/messages/batches/$MESSAGE_BATCH_ID/cancel \
    -X POST \
    -H 'anthropic-version: 2026-10-21' \
    --aws-sigv4 "aws:amz:$AWS_REGION:aws-external-anthropic" \
    --user "$AWS_ACCESS_KEY_ID:$AWS_SECRET_ACCESS_KEY" \
    -H "x-amz-security-token: $AWS_SESSION_TOKEN" \
    -H "anthropic-workspace-id: $ANTHROPIC_AWS_WORKSPACE_ID"
```

**If you use Google Cloud (Anthropic managed)**, put the project and workspace in the URL and get the bearer token from gcloud:

```bash
curl https://claude.googleapis.com/v1/projects/$ANTHROPIC_GOOGLE_CLOUD_PROJECT/locations/global/workspaces/$ANTHROPIC_GOOGLE_CLOUD_WORKSPACE_ID/invoke/v1/messages/batches/$MESSAGE_BATCH_ID/cancel \
    -X POST \
    -H 'Content-Length: 0' \
    -H 'anthropic-version: 2026-10-21' \
    -H "Authorization: Bearer $(gcloud auth application-default print-access-token)"
```

The endpoint lists three headers, all optional. `anthropic-version` is a string, and each command above sets it to `2026-10-21`. `anthropic-workspace-id` is also a string, and only the AWS command carries it; the Google Cloud command names its workspace in the path. `anthropic-beta` is an array of AnthropicBeta values, and none of the three commands includes it.